A newsletter editor's fact-checking tool has Claude look up claims on the web. The developer's agent loop was built for custom functions, so it tries to answer every tool call it sees, including the web searches.

Those calls need no answer. Web search is a server tool on the Claude API, which means the API executes it. When a turn contains only server tool calls, the result blocks, such as `web_search_tool_result`, are normally already in the response, so the loop sends no client `tool_result` blocks. It can simply read Claude's reply.

A server-only turn can come back suspended, for example with `stop_reason` `pause_turn`. The loop then re-sends that response as-is, with the same tools, to let Claude carry on. If Resumable Messages (beta) is enabled, a `pause_turn` response is continued with its resumption token.